Which user, in which Workspace, with which role: the example 200 response of the Claude API's beta List Workspace Members endpoint answers all three for the member in its `data` array. The ID starting with `user_` is in `user_id`, the ID starting with `wrkspc_` is in `workspace_id`, and the example's role, `"workspace_admin"`, is in `workspace_role`. A fourth field, `type`, labels the object as `"workspace_member"`.